A mining equipment dealer reports that it has finished setting up its Amazon S3 bucket for a parts manual assistant built on Claude, yet **Test setup** doesn't pass. Looking through the dealer's Terraform file, the assistant's developer spots the string `o-xxxxxxxxxx`.

That string identifies where the file came from. The copies of the CloudFormation template and Terraform file in Anthropic's documentation for Enterprise Frontier Safeguards (EFS) show `o-xxxxxxxxxx` in place of Anthropic's AWS organization ID. They are meant for reviewing the role policies, and a setup made from either copy fails **Test setup**.

The file that the dealer should run comes from the Create in AWS step of the **Connect storage** dialog box, where the commands already include the vendor's organization ID and the dealer's user profile ID. The documentation copy shouldn't be deployed or used as a place to copy a trust policy from.